**A 400 with no hint: what to do next**

Sometimes the Claude API rejects a thinking block with "The block is bound to a different conversation" and adds nothing about `system`, `tools`, or a differing message. The comparison is then up to you: lay the failing request beside the earlier ones and find what changed ahead of the block. In a long `claude-mythos-5-1` session, or one on any other model with preserved thinking, look for messages that are still present although they were already summarized. One known cause of the unexplained error is that pairing, the original messages sent along with their compaction block.